**How does `ant apply .` know which file is an agent and which is an environment?**

*Is it purely the folder name?*

The folder is only the second of three checks. While walking a directory, `ant apply` (the `ant` CLI command that syncs Claude API resources with files) decides each file's kind, meaning its resource type, using the first rule that matches:

1. The file has a top-level `type` field.
2. The file sits directly in `agents/`, `environments/`, `memory_stores/`, `deployments/`, or `vaults/`.
3. The file name begins with the kind, as in `environment_staging.md`. Vaults are excluded from this rule.

Because the first match wins, a top-level `type` outranks the directory, and the directory outranks the name.